Forty of the 9,000 plant care sheets that a nursery ordered from Claude in bulk came back as failures. The developer now emails all failures to himself for manual review, though he suspects that many just need another try.

Claude's Message Batches API gives enough detail to sort them automatically. When a result's type is `"errored"`, the API error sits at `result.result.error.error` in the TypeScript SDK. An error `type` of `"invalid_request_error"` is a validation error: the request must be fixed before it is retried. Other types are treated as server errors, which are safe to retry.

```typescript
if (result.result.type === "errored") {
  const apiError = result.result.error.error;
  if (apiError.type === "invalid_request_error") {
    console.log(`[${result.custom_id}] Validation error - fix and retry`);
  } else {
    console.log(`[${result.custom_id}] Server error - safe to retry`);
  }
}
```

Only the validation errors need his inbox. The rest go into a new batch unchanged.